Two engineers at a property management firm disagree about which Claude model should sort tenant maintenance requests. Aiko worries about the monthly bill, and Ben worries that tenants will wait too long for a reply. Neither has measured anything.

On the Claude Platform, the models to choose among for a job are Fable, Opus, Sonnet and Haiku. The Claude Academy course Claude Platform 101 teaches developers to make that choice with evidence instead of guessing. The method is to run a simple evaluation, meaning a test on one's own examples, and then weigh cost against latency, the time a response takes to arrive.

For Aiko and Ben, the examples are their own maintenance requests. They run those requests through the candidate models, compare the results, and choose once they can see the cost-and-latency trade-off for their workload.